With **Allow API keys to perform sensitive actions** enabled in a Claude Console organization, a Console Admin API key can send invites through the Admin API, including invites to the admin role. That applies to a stranger who finds the key as much as to its owner: they could invite themselves as an admin. Removing the key later takes away the key only, and the person who invited themselves remains in the organization.